**How to re-check the version pins of mcp-server-dev**

A version pin is a claim that depends on a specific release of a package, schema or template. In Anthropic's mcp-server-dev plugin (claude-plugins-official repository on GitHub), every such claim is collected in `build-mcp-server/references/versions.md`, which maintainers are told to check before anything else when updating the skill. All six entries were last verified in 2026-03. The file supplies three shell commands for repeating the verification.

1. Look up the newest release of the ext-apps package. This command prints the latest version of `@modelcontextprotocol/ext-apps`:

```bash
npm view @modelcontextprotocol/ext-apps version
```

2. Confirm that the Cloudflare template is still in place. The call asks the GitHub API for the template's `src/index.ts` file and extracts its `sha` field:

```bash
gh api repos/cloudflare/ai/contents/demos/remote-mcp-authless/src/index.ts --jq '.sha'
```

3. Check the MCPB manifest schema. MCPB is the bundle format that the `build-mcpb` skill produces: a local stdio server packaged with its runtime, so users can install it without Node or Python. The skill documents version v0.4 of the manifest schema, and the schema file is `schemas/mcpb-manifest-v0.4.schema.json` on the main branch of the `anthropics/mcpb` repository.

```bash
curl -sI https://raw.githubusercontent.com/anthropics/mcpb/main/schemas/mcpb-manifest-v0.4.schema.json | head -1
```

Here `curl` requests only the headers for the schema file, and `head -1` keeps the first line of that output.